**Keep Developer API keys and access tokens from the agent**

A Developer API key or a Claude API access token should not be given to an agent in Claude Managed Agents (beta) that uses async tools. The agent calls its tools from scripts, and a script can act with any credential that its calls can use. With either of these two credentials within reach, a script can confirm its own call.